**Overheard at a planning session: which traffic does EFS reach?**

Two engineers, Priya and Tomas, were preparing a Claude Platform workspace for Enterprise Frontier Safeguards (EFS), the beta Zero Data Retention offering for eligible organizations that use Claude's most capable models.

**Tomas:** Only the report generator calls Claude Fable 5.2. Can we switch EFS on for that model and leave the rest of the workspace alone?

**Priya:** Not on Claude Platform. The unit is the workspace. From the moment EFS takes effect there, each request to each model in that workspace falls under it.

**Tomas:** The tagging service uses a model with no data retention requirement. Surely that one is skipped.

**Priya:** It isn't. Models that don't require retention are included too, as long as the request goes through the EFS workspace.

**Tomas:** Then how do we draw a line between the two services?

**Priya:** With separate workspaces. We create one for EFS and send the report generator there. A request lands in whichever workspace its Developer API key or workspace ID points to.

**Tomas:** Will creating it disturb the keys that the tagging service already uses?

**Priya:** No. A new workspace leaves the existing workspaces and their Developer API keys exactly as they are.

**Tomas:** Anything the new workspace won't cover?

**Priya:** EFS covers Messages API requests. It doesn't cover data that platform features store for their own use, such as code execution containers, Files API uploads, Batch API results, or Claude Managed Agents sessions. It also isn't HIPAA-eligible or covered by a Business Associate Agreement, so protected health information must not go to an EFS workspace.